A graduate student has a shell loop that sends interview snippets to Claude one call at a time. She does not need instant answers and would like to hand everything over in a single submission, testing first from the terminal.

The Message Batches API on Claude Platform fits: it processes multiple Messages API requests at once, starts immediately, and can take up to 24 hours. This curl command calls the beta Create a Message Batch endpoint with one request:

```bash
curl https://api.anthropic.com/v1/messages/batches \
    -H 'Content-Type: application/json' \
    -H 'anthropic-version: 2026-10-21' \
    -H "Authorization: Bearer $ANTHROPIC_API_KEY" \
    -d '{
          "requests": [
            {
              "custom_id": "my-custom-id-1",
              "params": {
                "max_tokens": 1024,
                "messages": [
                  {
                    "content": "Hello, world",
                    "role": "user"
                  }
                ],
                "model": "claude-opus-5-5"
              }
            }
          ]
        }'
```

Each entry of `requests` pairs a `custom_id`, unique within the batch, with `params`, the Messages API parameters for that request. She adds one entry per snippet, up to 100,000.